**Partial strip versus full strip of thinking blocks**

A partial strip answers the Claude API's preserved-thinking 400, raised when history before a replayed block changed, by deleting the block the error names and every later `thinking` and `redacted_thinking` block. A full strip deletes every block of those two types. The full strip replaces the partial one when the history holds `role: "system"` messages or two messages of the same role in a row. In either case the deleted blocks stay out of all later requests.